Adding a new department takes hours on the Athena Intelligence platform once the initial deployment is done, according to Anthropic's case study on the startup. Natural language configuration is used for this instead of custom model training. Because each workflow is defined by a system prompt, a set of plain-language instructions for Claude, developers are not needed when business users create or change one.